**I've just inherited upkeep of our copy of the AI Governance plugin from claude-for-legal. When am I supposed to touch the currency watch file, and does it matter much if I let it slide?**

It matters, by the file's own account. The AI Governance Currency Watch (`references/currency-watch.md` in Anthropic's anthropics/claude-for-legal repository) warns: "A stale watch list is worse than no watch list — it looks current while being wrong." It asks to be updated on two triggers: when you notice that a date it lists has passed, or that a rule it lists has changed. Whenever you update any entry, you are also asked to update the last-verified date at the top of the file. The file describes itself as current as of May 2026.